**True or false: test your knowledge of Claude's structured outputs**

Structured outputs on Claude Platform consist of JSON outputs (`output_config.format`), which shape Claude's response, and strict tool use (`strict: true` on tools), which validates tool names and inputs against a schema. Judge each statement before reading the answer.

**1. A developer must write a JSON schema by hand to use JSON outputs.**
False. The structure can be a JSON schema or a type in the developer's programming language. Either way, it is sent with the request.

**2. The structured JSON appears in the response's text content block.**
True. With JSON outputs, Claude returns the schema-following JSON there.

**3. A request has to choose between JSON outputs and strict tool use.**
False. They can be used separately or combined in the same request.

**4. When both features are on, the response always holds the JSON straight away.**
False. Claude might respond with the JSON in a `text` block, or it might first call the tool through a `tool_use` block. Code has to look at each block's type.

**5. Nothing at all is cached when structured outputs are used.**
False. Prompts and Claude's outputs are not stored, but the JSON schema is cached for up to 24 hours since last use. The feature's Zero Data Retention (ZDR) eligibility is qualified, with restrictions applying to Covered Models.

**6. Strict tool use has different retention terms from JSON outputs.**
False. It uses the same grammar pipeline, and the same terms cover it.

**7. A response can fail to match the schema.**
True, though it is rare. On models later than Claude 5.5, a stop reason can indicate when it happens.